Tone, clarity and grammar are the three criteria that a developer drafted for scoring a florist's Claude-powered order intake. Then she ran it once and got back a JSON object with stems, colors and a delivery date. Her criteria had no prose to apply to.

A Claude flow under evaluation can produce text, JSON, a tool trajectory (the series of tool calls that the model makes) or a file. Which one applies should be settled before the eval is built, by reading the code of the entry point, the function, endpoint or script that takes user input and returns the output that matters. The same reading shows the model, provider, system prompt and tools. Had she opened the intake function first, she would have known the output was JSON and planned her grading around those fields.